Does the request use Agent Skills? That question settles how a Go program fills in `Container` on a Messages API call. If the answer is yes, the skills, and on later requests the container id too, go into the `OfContainers` variant. If the answer is no and an earlier container must be reused, the id goes by itself into `OfString`. In the Anthropic Go SDK, both variants belong to `anthropic.MessageCreateParamsContainerUnion`.

```go
// skills, plus the id from an earlier response
anthropic.MessageCreateParamsContainerUnion{
    OfContainers: &anthropic.ContainerParams{Skills: skills, ID: anthropic.String(id)},
}

// no skills
anthropic.MessageCreateParamsContainerUnion{OfString: anthropic.String(id)}
```